**Worked Example: Classic Scopes for a Zoom Task App**

Suppose a developer plans a Zoom app in which a user manages their own tasks. The developer matches each feature to a classic OAuth scope, a named permission tied to specific Zoom APIs, using the listings in `skills/oauth/references/classic-scopes.md` from the Zoom plugin in Anthropic's knowledge-work-plugins repository.

The first feature displays tasks. "List tasks" and "Get task details" both fall under `tasks:read`, which concerns a user's tasks. The account-level counterpart, `tasks:read:admin`, covers the same two APIs.

The second feature creates and edits tasks. The entry for `tasks:write`, described as "Update or trash tasks", lists "Create a new task" and "Update task fields". The developer notes that `tasks:write:admin` is listed with "Update task fields" alone, so it is not the entry for creation.

A delete button calls "Delete a task", which has separate scopes: `tasks:delete` and `tasks:delete:admin`.

Assigning work requires another family. Getting a task's assignees is under `tasks_assignee:read`, while adding assignees and removing one are under `tasks_assignee:write`. Collaborators are handled in parallel: `tasks_collaborator:read` gets them, and `tasks_collaborator:write` adds collaborators or removes one. For comments, `tasks_comment:read` gets a task's comments, and `tasks_comment:write` adds a comment or deletes one. Each of these six scopes has an `:admin` version associated with the same APIs.

The resulting list for the app is:

```
tasks:read
tasks:write
tasks:delete
tasks_assignee:read
tasks_assignee:write
tasks_collaborator:read
tasks_collaborator:write
tasks_comment:read
tasks_comment:write
```